**I see that Zoom Mail has both an update endpoint and a patch endpoint for labels. I assume they share a scope. Can you confirm, and list the other label scopes?**

They do share one. The granular OAuth scopes reference in the Zoom plugin, part of Anthropic's knowledge-work-plugins repository, lists `email:update:label` both for updating a specified label and for patching it.

For the other Zoom Mail Labels endpoints, creating a new label in the mailbox uses `email:write:label`, getting a specified label uses `email:read:label`, listing labels uses `email:read:list_labels`, and deleting an existing label uses `email:delete:label`. Each scope also appears with an `:admin` suffix, such as `email:update:label:admin`.